Guidance that should vanish from Claude's view after one turn comes with two obligations in the Messages API. It may contain only text, so `tool_addition` and `tool_removal` blocks, `output_config` and `cache_control` are all rejected on it. It also has to be resent unchanged, byte-for-byte, even after it stops rendering; on models with preserved thinking, dropping or rewriting it can lead to a 400 error. Such an entry is a turn-scoped system message, marked `clear_at: "next_user_message"` and enabled on select models by the `mid-conversation-system-clear-at-2026-08-21` beta header.